**Which TRES Finance report gives the most thorough reconciliation, and how should I work through it?**

That is Ledger Reconciliation, API type `RECONCILIATION_LEDGER`, in the Reconciliation Reports category. The report catalog of the tres-report-advisor skill, part of the TRES Finance plugin for Claude Code, calls it the most comprehensive reconciliation and credits it with 5 check layers. The catalog's advice is to open the Summary tab first and drill down into the other tabs only if checks fail. It also names a lighter option: when all that is needed is a simple roll-forward, meaning a bridge from opening to closing balances, the Asset Roll Forward report is the smaller export.